Rubén Rossi runs admissions for a coding bootcamp and has put off asking Claude about a statistics concept because his applicant spreadsheet is not ready. He assumes he must upload something before Claude can tell him where his thinking goes wrong.

He does not. In Claude, diagnosing a misconception works from conversation alone, so Rubén can start right away by describing the concept and what he already understands. A file matters only when he wants a personalized workbook, meaning a spreadsheet of exercises and analysis built on his own numbers. For that, he attaches a CSV or XLSX export of his data. Claude Opus 5.5 then scans the entire dataset and shapes the analysis around his actual figures.